**Continuing a paused response while `resumption` is on**

With `resumption` enabled on the Claude API beta Messages endpoint, the server can reply with HTTP 400 to say that nothing but a token will continue a given response. What the caller does next depends on the paused response. Where it carries a token, that token goes into the request. Where it carries none, the caller either begins a new turn or turns `resumption` off. This error is identified by the code `resumption_token_required`.